# Changing skill visibility without editing JSON

Claude Code can fill in `skillOverrides`, its skill visibility setting, so that nobody has to type the JSON by hand. With a skill highlighted, each press of `Space` moves it to the next state, and `Esc` stores the choice in `.claude/settings.local.json`. A skill marked `user-only` on screen has the value `"user-invocable-only"` in the setting. The menu that does all this is `/skills`.